A dental-equipment maker ships two products that will both call Claude through the company's Google Cloud project: a TypeScript server behind the online manual, and a C# desktop tool for service engineers. The developers search their usual Anthropic packages for a Google option and are unsure what to install.

Each language has a dedicated package for Claude Models on Google Cloud (Anthropic managed), the Anthropic-operated API that uses Google credentials. Both clients are in beta.

TypeScript, after `npm install @anthropic-ai/google-cloud-sdk`:

```typescript
import { AnthropicGoogleCloud } from "@anthropic-ai/google-cloud-sdk";

const client = new AnthropicGoogleCloud();
```

C#, after `dotnet add package Anthropic.GoogleCloud`:

```csharp
using Anthropic.GoogleCloud;

var client = new AnthropicGoogleCloudClient();
```

The class names differ: C# adds `Client` at the end, and TypeScript does not. These packages are not for Vertex AI, whose client names contain `Vertex`.